**How big is the end-to-end eval in the RAG cookbook, and how long does it take?**

The end-to-end evaluation in the Claude Cookbook guide "Retrieval augmented generation" (July 2, 2024) covers 100 questions and prints running accuracy along the way. In the recorded Level 3 run, which combined summary indexing with re-ranking, Claude 3 Haiku generated answers and Claude 3.5 Sonnet judged them. After 90 questions it printed:

```
Processed 90/100 questions. Current Accuracy: 0.8000
```

At that stage each question took roughly 5 to 6 seconds, and the run finished at 0.81 accuracy. Expect different absolute values on current models. A full run may hit rate limits depending on your usage tier, so consider skipping it if you want to conserve tokens.